**I'm streaming a Managed Agents session but see no live preview of the agent's message. Is there a switch for that?**

Yes, live previews are opt-in. The Claude Managed Agents (beta) StreamEvents endpoint, which streams a session's events over server-sent events (SSE), takes an optional `event_deltas[]` parameter:

```
GET /v1/sessions/{session_id}/events/stream?event_deltas[]=agent.message
```

With it set, you opt in to the live-preview events `event_start` and `event_delta`. The parameter takes `agent.message` or `agent.thinking` as its value. Choose `agent.message` to preview the agent's messages and `agent.thinking` to preview its thinking. Your stream handler then needs cases for the `event_start` and `event_delta` events. A raw HTTP request also needs the `anthropic-beta: managed-agents-2026-04-01` header.